The head of a small investment club is about to recommend a financial data add-on to the other members. One of them assumes that anything appearing in Claude's marketplace has been checked and guaranteed by Anthropic, and asks her to confirm it.

She cannot, because the Claude marketplace listing for the Aiera plugin carries a warning on this point: "Only use plugins from developers you trust. Anthropic does not control which tools developers make available and cannot verify that they will work as intended or that they won’t change."

The warning gives its reasons. Anthropic has no control over the choice of tools that a developer offers. It cannot verify that those tools will work as intended, and it cannot verify that they will stay the same. Before using the Aiera plugin, then, the members need to decide whether they trust its developer.